Priya runs operations for a small online shop and has built an assistant on the Claude Agent SDK. She wants it to look up orders in a database, post updates to Slack, and check issues on GitHub. Her plan was to hand-write a separate tool for each service, and the list keeps growing.

The Model Context Protocol (MCP) removes that work. MCP is an open standard for connecting AI agents to external tools and data sources. An agent built on the Claude Agent SDK can use it to query databases, integrate with APIs such as Slack and GitHub, and reach other services without custom tool implementations.

Priya adds each MCP server to the `mcpServers` option of `query()` in TypeScript (`mcp_servers` in Python's `ClaudeAgentOptions`), or to a `.mcp.json` file at the project root. She then lists the tools she wants to permit in `allowedTools`, for example `mcp__github__*`.